The `toolSearchEnabled` key of Claude Desktop on third-party (3P) deployments is named for tool search, the loading of MCP tool definitions only when Claude needs them, but on some connections it controls more. With a base URL set on Vertex AI, Bedrock or Bedrock Mantle, and on Foundry, the key also switches Claude Code's other betas. A change to its value on those connections is therefore not limited to tool search.